Oluwaseun is on call for a software consultancy and is writing a runbook for the script that reads the contents of the team's Claude Tag Bundles. He wants the runbook to name every specific refusal the script might receive so that nobody is surprised at night.

The script uses the Claude API's beta Get Bundle Plugins endpoint, `GET /v1/organizations/claude_tag/bundles/{bundle_id}/plugins`, which lists the identifiers of a Bundle's Plugins. It has four specific error codes, and all of them come with HTTP status 403:

- `api_key_scope_missing`
- `claude_tag_writes_not_enabled`
- `compliance_configuration_restricted`
- `organization_level_scoped_api_key_required`

The endpoint can also return the Claude API's general HTTP errors, so the runbook needs a catch-all entry next to these four. Each specific code is found at `error.details.error_code` in the response body.